**What Explore and Plan skip at startup in Claude Code**

Explore and Plan, two of Claude Code's built-in subagents, start without your CLAUDE.md files and without the git status snapshot. Explore searches and analyzes codebases, and Plan designs an implementation during plan mode. Claude Code leaves those two inputs out so that research stays fast and inexpensive. An instruction that lives only in a CLAUDE.md file is therefore not loaded when either of these subagents starts.